**Handoff notes for the next maintainer of the long-response client**

You are inheriting a client that uses Resumable Messages on the Claude API. The feature spreads one assistant turn over several Messages API requests: a long response can pause, the API returns a resumption token, and the next request carries the token so that Claude continues.

**Leave the beta header in.** The value `resumption-2026-10-08` is what gates the feature. Beta headers exist to expose experimental features and new model capabilities before they become part of the standard API, and Resumable Messages are still in that stage.

**Don't write a decoder for the token.** It is an opaque value, and the output in it isn't readable by its holder. The client saves it and sends it back. To resume later, the client also keeps the request, the complete blocks and the latest `container` ID if there is one. The token expires after 24 hours.

**If someone asks about zero data retention (ZDR),** the accurate answer has three parts:

1. Resumable Messages are eligible for ZDR.
2. Under ZDR, pausing a turn adds no retention, because the token is held by the developer.
3. The model in use may have data retention requirements of its own, and those still apply.

**If someone proposes message threads or Message Batches,** don't carry that answer over. Neither is eligible for ZDR, and pairing either one with Resumable Messages leaves it ineligible. The ZDR eligibility of Resumable Messages doesn't extend to the features they are combined with in these two cases.